**Paths copied from other EFS pages are one level short**

A customer who copies folder paths beginning with `<organization ID>/` from other Enterprise Frontier Safeguards (EFS) pages will miss a level in their own Google Cloud Storage bucket. Three things are affected: the access granted to reviewers, `safeguards-data/slab/`, and `review-responses/`, from which Anthropic reads the customer's responses to Safety Cases. Let the customer know that on Claude Platform their folders include the user profile ID, under the prefix `<organization ID>/<user profile ID>/`.